A crossword app drafts its clues with the Claude API, and the editor has assembled two hundred scored examples of good and bad clues. Until now the developer judged each cost cut by skimming a few outputs and hoping.

Those scored examples amount to an eval, a repeatable check of output quality, and having one turns cost optimization into a hillclimb. The procedure is short: change a single lever, score the result against the eval, then keep the change or revert it before moving on. The developer might trim the input, run the eval and keep the trim, then later lower effort, run the eval again and revert if the scores fall. Because only one thing moves per round, any shift traces back to its cause. This loop is Step 3 of `/claude-api cost-optimize`. An eval validates only the traffic class that it covers.